`AgentCreateParams` and `SessionCreateParams` are the request types for the two steps of the minimal Claude Managed Agents (beta) flow in the Java SDK. The first goes to `client.beta().agents().create(...)` and yields a reusable, versioned agent, the object that holds the model, system prompt and tools. The second goes to `client.beta().sessions().create(...)` and starts a session that references that agent. Here `environment` was created earlier.

```java
var agent = client.beta().agents().create(AgentCreateParams.builder()
    .name("Coding Assistant")
    .model(BetaManagedAgentsModel.of("claude-opus-5-6"))
    .system("You are a helpful coding assistant.")
    .build());

var session = client.beta().sessions().create(SessionCreateParams.builder()
    .agent(agent.id())
    .environmentId(environment.id())
    .title("Quickstart session")
    .build());
```